Kenji, a backend developer at a logistics firm, guides and approves every step Claude takes, so he can manage only a few tasks at once. Anthropic's article "The path to an AI-native SDLC" names this as a common Build stage issue and suggests a progression through three levels called Crawl, Walk and Run.

At Crawl, the engineer agrees the approach with Claude before any code is written, including which files will change and which tests to run, then reviews each edit and command. At Walk, Claude builds from spec.md, the document covering requirements and design, in auto mode, using shared skills, hooks and a well-maintained CLAUDE.md. At Run, engineers run several sessions at once, each in its own environment within set limits and with a clear definition of done. Since Kenji still reviews each edit, Walk is his next level.